Oksana maintains a firmware toolchain and has already tailored her repository's permissions file for a port, including a change she made at an earlier checkpoint. She worries that Claude will interrupt her because the file no longer matches the stock template.

Under the Claude Code Migration Kit's translation kickoff prompt, `prompts/04-translation-kickoff.md`, an adapted file is acceptable. Claude is told to proceed silently when `.claude/settings.json` exists and carries deny rules for this migration's expensive commands. That covers the template adapted per `templates/settings.README.md`, including any dissolve edit (an edit tied to Step 4 dissolving into the translation loop) that the human made at a gate.

With an existing file, only two conditions call for Claude to halt and ask: the file lacks deny rules entirely, or Claude can't tell whether the human sanctioned what is there. In every case the prompt says never to install and never to overwrite.